# Questions and answers on failed Sentry triage runs

These answers follow the debugging table for the Sentry triage quickstart in `anthropics/claude-quickstarts`, a scheduled Claude Managed Agent that reaches Sentry through MCP tools.

**Why does `run_now.py` find no files?** The report goes to `/mnt/session/outputs/`, and the Files API captures it automatically, but indexing can trail the idle session by 1-3 seconds. The script retries a few times. If the list is still empty, check the streamed transcript to see whether the agent wrote the file.

**Why does the session never call a Sentry tool?** The `mcp_toolset` may be missing, its `mcp_server_name` may not match the `mcp_servers` entry, or the tools may have been disabled in the Console after an agent update.

**Why is the session parked, waiting for confirmation?** A tool's `permission_policy` is `always_ask`, and scheduled runs have no one to answer. Set it back to `always_allow` and re-pin the deployment.

**What produces `mcp_egress_blocked_error`?** The environment's `networking` lacks `allow_mcp_servers: true`.

**What does a 403 in a tool result mean?** The grant may be missing **Inspect Issues & Events** and **Seer**, or the organization may refuse user-bound OAuth tokens.

**Does `mcp_authentication_failed_error` always mean the same thing?** No, timing matters. On the first run it suggests that SSO enforcement or a similar policy rejects the user-bound token; an org-issued token would need `Sentry-Bearer`, a scheme that the vault cannot send. After earlier successes it suggests a failed refresh from a revoked grant or lapsed upstream session. `mcp-oauth-validate` shows the failing step, and the fix is to archive the credential and run setup again:

```bash
ant beta:vaults:credentials archive --vault-id <vault-id> --credential-id <credential-id>
./agents/setup.sh
```